The published types of `@anthropic-ai/sdk` are meant to be verified as well whenever one of the SDK's ecosystem test projects is type-checked. Those projects consume a packed tarball of the Anthropic TypeScript SDK in order to test what users actually get. Anyone adding such a project brings the package's types into the check by compiling with `skipLibCheck: false`.